**Q: So with Gusto connected, Claude for Small Business just runs payroll without me?**

No. The partner statement about Gusto, published in Anthropic's announcement of new Claude for Small Business workflows and integrations, describes Claude handling the prep for a payroll run. By that account it confirms there is cash to cover the run, pulls the hours, flags anything that looks off, and stages the run.

The decision stays with the owner. In the statement's words, "You still review and approve before any action is taken."